**Q: If we switch off Artifacts in Claude Desktop on 3P, does that wipe everyone's decks? And I assume it kills the interactive pages too?**

No on both counts. While the managed-configuration key `artifactsEnabled` ("Allow Artifacts") is off or unset, users cannot open the designs and slide decks already on a device, but those files are not deleted. Leaving the key unset locks people out of them just as setting it to `false` does.

The interactive pages are called live artifacts, and on a device they do not depend on `artifactsEnabled` at all. A separate key, `liveArtifactsEnabled`, governs them. An administrator who wants to stop live artifacts in Claude Desktop on 3P has to turn that key off, because changing `artifactsEnabled` leaves them as they are.